Subsection 10.2 of the clinical-trial-protocol skill, from Anthropic's anthropics/healthcare repository, spells out who is notified when a study terminates early. FDA is told within the timeframe that regulations require, for IND (drug) and IDE (device) studies. The institutional review board (IRB) is told immediately and given the reason. Every enrolled participant receives a letter explaining the termination, and all investigator sites are notified. The study's ClinicalTrials.gov status is updated to "Terminated" with the reason.